**Is there a rule of thumb in `/claude-api hillclimb` for when to stop editing prompts and audit the scoring criteria instead?**

Yes, and it is counted per failure bucket, meaning a group of failing cases with a shared cause. `/claude-api hillclimb` improves a Claude-powered app in rounds of change and re-run against a fixed eval. When one bucket has held out through three rounds of content that looks correct to you, re-read that bucket's rubric (its grading criteria) before writing round four. The condition matters: the added content has to look right and still fail to move the bucket. If the re-read leads you to edit the rubric, the job isn't finished there. Re-grade everything under the new rubric and quantify how far the grades shifted.